**Keeping the webhook secret token in step with Zoom Marketplace**

A Zoom Team Chat bot stores its webhook secret token in `.env`, and that value should be the same as the one in Zoom Marketplace:

```bash
ZOOM_VERIFICATION_TOKEN=your_webhook_secret_token
```

Comparing the two values is the remedy that the chatbot setup example of the Zoom plugin, a partner-built plugin in Anthropic's knowledge-work-plugins repository, gives for one webhook problem. The example's troubleshooting table labels that problem "Invalid signature".